**Stateful sessions and what they mean for retention**

Transcripts from Claude Managed Agents sessions remain until you delete them, because a session is a stateful resource. Zero data retention (ZDR) isn't available here except for self-hosted Managed Agents under Legacy ZDR, and no Managed Agents sub-feature is HIPAA eligible. Requests to `/v1/sessions`, `/v1/environments` and `/v1/agents` fall under these terms. They hold for workload authorization grants, the beta feature that lets an agent access an MCP server under its own identity.